**Which Compliance API call gives me the actual conversation?**

*Total newcomer here. I can list activities fine, but I wanted to read what people asked Claude and what it answered.*

You're looking at the Activity Feed, which is an event log. It tells you who did what and when: authentication, chat creation, file uploads, project changes, administrative actions, and similar resource events. Prompt text and model responses are never captured there.

Message bodies and file contents come from the Compliance API's chat, message, and file endpoints. Call them with a Compliance Access Key, which the primary owner or an organization owner creates in claude.ai, and make sure that it carries the `read:compliance_user_data` scope. These endpoints cover Claude Enterprise content only.